A large repository does not have to move in order to be modernized with the code-modernization plugin from anthropics/claude-plugins-official. A symlink can point to its real location, or the user can place a copy in the workspace; the plugin does no copying on the user's behalf. Either way, the code is reached through the path `legacy/$system`, where `$system` is the system's name. Under the instructions of the `modernize-preflight` command, Claude must leave everything beneath that path unmodified.